**`platform_workspace_member_viewed` and `platform_workspace_members_listed`**

Two activity types in the Claude Compliance API feed (`GET /v1/compliance/activities`) record reads of workspace membership. `platform_workspace_member_viewed` means that one workspace member was viewed, and it carries `user_id`, the tagged ID of the viewed member, and `workspace_id`. `platform_workspace_members_listed` means that a workspace's members were listed; it carries `workspace_id` and has no `user_id` field. Their objects are `PlatformWorkspaceMemberViewed` and `PlatformWorkspaceMembersListed`.